A plumber who opened a terminal for the first time last week is building a skill, a set of reusable instructions for Claude, to write up job estimates. He worries that he'll be lost in programming vocabulary. The `skill-creator` skill, from the skill-creator plugin in anthropics/claude-plugins-official, expects users across a wide range of familiarity with coding jargon, though it supposes that most are probably fairly computer-literate.

It therefore tells Claude to pay attention to context cues when choosing how to phrase things. By default, "evaluation" and "benchmark" are borderline but OK. "JSON" and "assertion" are held to a higher bar: Claude should see serious cues that the user knows them before using them unexplained. When in doubt, Claude may briefly define a term. The plumber has given no such cues, so an assertion would come with a short definition.